Two co-founders are testing several new directions for their company and are curious how another small team built its experiments quickly. HumanLayer went through that phase while exploring alternative product ideas and pivot angles. Dexter Horthy and his team were already strong proponents of Claude models for coding, so when Anthropic launched Claude Code they began using it for those experiments immediately. "We just wrote everything with Claude Code," Horthy said in Anthropic's November 2025 article on Y Combinator startups. He singled out one later release: "When the Claude Agent SDK launched with Opus 4 and Sonnet 4, enabling headless agent execution, we knew this was going to be a big deal."